**Resolve, document, close, move on**

A person staffing a support queue writes a brief record of each resolved ticket, closes it and starts the next, without leaving all earlier knowledge base articles and complete drafts open. The Claude Cookbook tutorial of November 24, 2025 used this routine to explain what an AI agent does when its history is condensed: the short summary plays the role of the brief record, and the detailed content is cleared. The feature is SDK-based automatic context compaction, enabled by `compaction_control` in the Anthropic Python SDK. On Opus 4.6, server-side compaction was the recommended alternative.